A platform administrator, Olu, distributes the company's plugin catalog through managed settings. One developer wiped his broken catalog list to get Claude Code installs working again and asks Olu for the catalog address so he can type it back in.

He doesn't need it for that catalog. After `~/.claude/plugins/known_marketplaces.json`, the registry of plugin marketplaces, is deleted or reset to `{}`, Claude Code re-registers the marketplaces that user settings or managed settings declare under `extraKnownMarketplaces`. This happens the next time the developer starts Claude Code in a folder he has trusted, so Olu tells him to launch it in one of his trusted project folders. Any other marketplace he had added himself still has to be restored with `claude plugin marketplace add <source>`.